A cancer immunology fellow drafts an application whose first sentence already names the method, the cells and the tissue. His mentor worries that the plan leaves no room to move if something doesn't work.

In Anthropic's Bio-Research plugin, the scientific-problem-selection skill names this trap "Too Many Fixed Parameters." Its warning is that fixing too many parameters at the outset creates a poor match between technique and application. The skill's example of over-constraining reads: "I will use spatial transcriptomics to study antigen-presenting cell and T cell interactions in the tumor microenvironment." That sentence fixes three things, namely the technique, the cell types and the context, and if any assumption fails, the project fails. The self-check is a count: has the scientist fixed more than 2 parameters before starting? The fellow's opening sentence fixes three.